**Review: one judge, two similar answers, opposite grades**

This review examines two neighboring results from the recorded end-to-end evaluation in the Claude Cookbook retrieval augmented generation guide (July 2, 2024). Claude 3 Haiku generated the answers, and Claude 3.5 Sonnet acted as an LLM judge, meaning a model that grades another model's output against a reference called the Correct Answer.

**Case A passed.** The question concerned interactive ways to learn Claude's capabilities. The reference named the Claude Cookbooks, with their interactive Jupyter notebooks, and the Developer Console, with its prompt generator tool. The generated answer covered both and also mentioned VoyageAI and further Developer Console details. The judge called these additions supplementary.

**Case B failed.** The question concerned ways to experiment with Claude, and the reference gave exactly two: claude.ai and the web Console. The generated answer mentioned both of them, grouped as one method, and added following the Quickstart guide for API calls as a second method. The judge marked it incorrect because the added method could not be verified from the Correct Answer.

**Finding.** Both answers went beyond their references. Claude 3.5 Sonnet usually accepted such extras in this run, but in Case B it rejected one, so its handling of additional information was inconsistent.

**Recommendation.** Keep automated grading. A reference answer in the same evaluation set holds that, when building evaluations for Claude, a larger volume of automatically graded test cases is better than a smaller set graded carefully by people. When reviewing results, read the judge's explanations for failed items to spot answers that were rejected only for unverifiable additions.